The Claude Opus 5 to Claude Opus 5.5 upgrade shifts the default effort level, which governs thinking, tool calling and self-verification, from `high` to `medium`. With each model at its default on Anthropic's SWE-bench Pro subset, tasks solved went from 91.9% to 92.8%, about the same score. Cost per solved task dropped 78%, or about 69% at Claude Opus 5's prices. Because the older model already solved most of these tasks, the cost of each attempt is what decided the saving.